**Questions and answers about Dremio's MCP server and its tools**

**What does Dremio's MCP server let an AI agent do?**
Dremio provides a Model Context Protocol (MCP) server, presented in the Claude marketplace as Dremio Cloud. Dremio's listing says the server allows AI agents to securely access enterprise lakehouse data, run queries against it and reason over it.

**How does the agent reach the data?**
By Dremio's account, the route is Dremio's unified semantic layer.

**Which tools does the Dremio Cloud listing name?**
There are seven, listed in this order:

1. `GetFailedJobDetails`
2. `BuildUsageReport`
3. `GetRelevantMetrics`
4. `RunSqlQuery`
5. `GetSchemaOfTable`
6. `GetTableOrViewLineage`
7. `SemanticSearch`

Four of the names begin with `Get`. The remaining three are `BuildUsageReport`, `RunSqlQuery` and `SemanticSearch`.

**Is lakehouse data copied or moved when an agent runs a query?**
The listing says it is not. Queries are executed directly on the data where it sits in the lakehouse, and Dremio states that this involves no duplication of the data and no movement of it.

**What kinds of lakehouse data does that statement mention?**
Iceberg, Parquet and Delta are the three that the Dremio Cloud listing names when it describes direct query execution.